**Troubleshooting Questions: `anthropic_beta_external_storage`**

These answers cover the External Storage resource of the Anthropic Terraform provider, which represents a bucket in your organization's cloud account that Anthropic writes inference data to.

**Why does the API return a 404?** The API gives that response if Anthropic has not enabled External Storage for your organization. The resource also needs an organization-level credential.

**I imported existing storage. Why wasn't it activated?** Activation is the step in which Anthropic checks the bucket. Terraform performs it as part of a create, but Terraform doesn't activate storage that it imports.

**Why doesn't my `id` start with `estrg_`?** The read-only `id` is normally the External Storage ID, which has that prefix. The exception arises through Claude Platform on AWS, where storage with a `provider_config.type` of `aws` uses its bucket ARN as the ID. The form is `arn:<partition>:s3:::<bucket_name>`, and `<partition>` is the partition of the region that holds the bucket.

**The API stopped accepting one of my beta values. What now?** Correct the resource's optional `betas` list and run `terraform apply -refresh=false`. An edit to that list alone updates the resource in place. Its values go into the `anthropic-beta` header alongside the provider's `betas` and `efs-2026-10-01`, which the resource always sends.

**My delete was refused, but `status.draining.removal_started` is true. Can I stop it?** No. On `draining` storage, a refused delete can start a removal, and that removal cannot be undone. Running another destroy completes it.